"Does the model refuse when it should?" is the first of six evaluation questions in Anthropic's "The enterprise guide to securing coding agents." The guide says the question matters because the model is the first check on a harmful request, making a bad action less likely. It counts refusal trained into the model's weights, with published rates, as a good answer. Its example of a weak answer is "Our system prompt instructs the model to decline."